Folders that contain folders, to any depth, need a schema that refers to itself, and such recursive schemas are unsupported in Claude API structured outputs. Complex array constraints are unsupported too. A flat file listing fits well: an array of objects holding strings, integers, numbers, booleans or null. Values can be fixed with `const` or limited with `enum`, subschemas combined with `anyOf` or `allOf`, and shared definitions kept in `$defs` and reused through `$ref`.